A law librarian worries that clinic students will copy cases from an AI tool straight into filings and never learn to find law themselves. The Claude for Law School Clinics plugin sets a limit aimed at that risk. Its `/research-start` command, which produces a research roadmap for an issue, gives leads and frameworks for the student to verify and develop. It explicitly does not provide legal citations as authoritative. A student who receives a roadmap of statutes, case law areas and search terms still has to look everything up and confirm it. The plugin's README describes this choice as both an ethical safeguard and a pedagogical feature: students still learn to research and use judgment, and they simply start from a better place.